A puzzle-game studio generates hints with Claude Opus 5.6. Players should see only the final hint, while designers want the model's reasoning in a debug console. The first attempt grabbed the opening item of the response and treated it as the answer.

A Claude API response holds a list of content blocks in `response.content`, and each block announces its kind in `block.type`. In Python, loop over the list and branch. A `"thinking"` block keeps its text in `block.thinking`, and a `"text"` block keeps it in `block.text`:

```python
for block in response.content:
    if block.type == "thinking":
        print(f"Thinking: {block.thinking}")
    elif block.type == "text":
        print(f"Response: {block.text}")
```

On Claude Opus 5.6 the thinking text is empty by default, so the request needs `thinking={"type": "adaptive", "display": "summarized"}` for the debug console to show anything.